When the Android emulator starts unreliably, a Zoom Video SDK Flutter app can be run on a real phone instead. Pairing comes first, with `adb pair <ip:pair-port> <pair-code>`, and both values are taken from Wireless debugging. Next, `adb connect <ip:connect-port>` connects to the phone using the mDNS connect port, and `adb devices -l` lists it. This sequence, along with the recommendation to use a physical Android device, is the ADB (Android Debug Bridge) setup in the Flutter setup guide of the Zoom plugin for Claude.